**I figured the efficient approach was one standard plan for every hire, with real project work starting on the first day. Is that what Anthropic's HR `/onboarding` skill recommends?**

No, its tips point the other way on both counts. The first tip, "Customize for the role", notes that an engineer's onboarding looks different from a designer's. The second, "Don't overload Day 1", says the first day should focus on setup and relationships and that deep work starts in Week 2. The Day 1 schedule in the skill's template fits that advice, with orientation, IT setup, team introductions and a welcome lunch. The `/onboarding` skill is part of the `human-resources` plugin in Anthropic's anthropics/knowledge-work-plugins repository.